Comparisons against a single-member enum have to be rewritten when C# code moves to v13 of the Claude API SDK (API version `2026-10-21`), because a required `Type` with one value is now a constant held in a `JsonElement`. An expression built on `message.Type.Value()` becomes a string test with `GetString()`:

```csharp
if (message.Type.GetString() == "agent.message") { }
```

For working out which variant a union holds, the existing methods `TryPick*`, `Switch`, and `Match` behave as they did in v12.